**I'm getting a 401 from the Zoom Meeting SDK on the web and I suspect our server's clock is off. Can that really cause it?**

It can. The fast decision tree in the Zoom plugin's Web Component View runbook names time skew as one of three things behind 401 or signature errors. The other two are the backend signature claims and an app credentials mismatch. The signature here is the Meeting SDK signature/JWT that your backend generates, and the app credentials are the Meeting SDK app's Client ID and Secret. If the clock turns out to be fine, look at the claims and the credentials. The Zoom plugin is in Anthropic's `knowledge-work-plugins` repository.